**I'm new to the Claude API. Could someone show me a command I can paste into a terminal to see the details of one organization role?**

The Get Compliance Role endpoint does this, and curl is enough to call it. Set three shell variables first: `ORG_UUID` for the organization UUID, `ROLE_ID` for the role's tagged ID (a value like `rbac_role_abc123`), and `ANTHROPIC_COMPLIANCE_API_KEY` for your compliance API key. Then run:

```bash
curl https://api.anthropic.com/v1/compliance/organizations/$ORG_UUID/roles/$ROLE_ID \
    -H 'anthropic-version: 2026-10-21' \
    -H "Authorization: Bearer $ANTHROPIC_COMPLIANCE_API_KEY"
```

The command sends a `GET` request with a version header and the key as a bearer token. A 200 response contains JSON with the role's `id`, `created_at`, `description`, `name` and `updated_at`.